A language school's developer has written a prompt for a Claude chatbot that answers enrollment questions. He typed five questions into it, liked the replies, and now his manager asks whether it can go live. He has nothing but that impression to offer.

The step that fits is an evaluation of the prompt. Anthropic's guidance for Claude support chatbots says prompts frequently need testing and optimization before production. Readiness should be judged through a systematic process that uses quantitative and qualitative methods together.

He begins with the success criteria defined for the chatbot and builds a strong empirical evaluation on them. For the school, that could mean counting correct answers about course dates and also reading transcripts for tone. The results let him optimize the prompt and give the manager evidence about how the chatbot performs.